The lite report builder for Claude app evals sits at `shared/evals/report/build-report-lite.mjs` inside the claude-api skill. It generates `report.html` for an eval made with `/claude-api build-eval`, weighs 15 KB and has no dependencies. Because the file belongs to the skill, a project's repository does not contain it by default, even after the eval has been committed. A team that wants its eval fully self-contained copies this one file into the committed eval directory.